Whoever is a member of a Slack channel can ask Claude to use the access attached to that channel. Access attached at the workspace level reaches public channels too, so the workspace is the wrong target for anything sensitive. Private channels are the only place to attach a sensitive Bundle, which is the Claude Tag term for a named set of access. Claude Enterprise organizations attach Bundles with the beta Claude Tag API.